**Q: After updating a vault credential via the Claude API, can I read the token back from the response to confirm it saved?**

No. The beta Update a Credential endpoint (`POST /v1/vaults/{vault_id}/credentials/{credential_id}`) returns a `BetaManagedAgentsCredential` object, which represents the credential stored in the vault, and sensitive fields are never returned in responses. A 200 response for a static bearer credential shows this, since its `auth` object lists the server URL and the type but no token:

```json
"auth": {
  "mcp_server_url": "https://example-server.modelcontextprotocol.io/sse",
  "type": "static_bearer"
}
```

That response also includes fields such as `id`, `vault_id`, `display_name`, `metadata`, `created_at` and `updated_at`.